# Exercise with solutions: three Monday mornings

You are improving a Claude-powered search assistant by hill-climbing on a fixed eval. A baseline run of the unmodified app exists, stored with its *environment fingerprint*: repo commit, lockfile hash, local patches or stubs, disabled tools and model id. The fingerprint is re-verified before every round's run. Decide what to do in each situation.

**Situation A.** Over the weekend a teammate updated dependencies, and the lockfile hash no longer matches.

**Situation B.** The fingerprint matches, but the baseline was measured two weeks ago. Today's candidate scores three points higher.

**Situation C.** As in B, except that the change under test alters a prompt that generates an index, the generation is stochastic, and the eval scores answers drawn from that index.

## Solutions

**A.** Take a new baseline. A changed fingerprint breaks the comparison whether the score goes up or down. The same would apply to a different model id, a newly disabled tool or an added stub.

**B.** Do not keep the change yet. Unchanged code commonly moves a few points from one measurement day to another, so three points may be drift. Run a *no-change control* (the app without the candidate change) alongside the candidate, and make the keep decision against the control's score.

**C.** Run a control, and make it regenerate the index. When a stochastic build sits between the lever and the score, re-running only the scorer is not enough.

In both B and C, the control re-run yields a free estimate of the same-environment flip rate, meaning how often results change with nothing altered. Treat that as a noise floor, and never place the keep gate inside it.